Claude's thinking pays off unevenly across tasks on the Claude API. The feature, which is the work Claude does before it answers, helps most when the result depends on steps. Math, coding, analysis, and agent work fit that description. A lookup or a short label gains little from it, and Claude thinks little about requests of that kind.